Priyanka, an accounts assistant, came to Claude through Cowork because her manager pointed her to the Claude Academy course "Introduction to Claude Cowork". She finished it and then noticed coworkers using Claude in places she had never tried. She wants one course that covers the wider picture.

"Claude 101" is that course. It is the companion to "Introduction to Claude Cowork", and it covers using Claude across all surfaces, meaning all the different places where a person can work with Claude. The Cowork course itself lists "Claude 101" among its learning paths for going deeper. Having studied how to delegate work in Claude Cowork, Priyanka can take "Claude 101" next to learn about using Claude on the other surfaces too.